An hour spent building something that already existed is an hour the owner paid for nothing. To avoid that waste, Claude is told to search before it builds, in this order: the Claude connector directory and MCP registry, Zapier, and scheduled exports. After reporting the finding, it builds a Zapier connection. Starting the Zapier work immediately is a mistake, and writing custom code against the tool's REST API is a worse one. These instructions come from build-connector, a skill in Anthropic's Small Business plugin.